**The same agent, ported to PHP and C#**

An event-ticketing company prototyped its agent in Python. Now the storefront team is rebuilding the setup in PHP and the back-office team in C#, and both are hunting for fields under the Python spellings.

The toolset configuration of Claude Managed Agents (beta) uses different casing by SDK language:

| JSON and Python | C# and Go | Java and PHP |
| --- | --- | --- |
| `configs` | `Configs` | `configs` |
| `name` | `Name` | `name` |
| `type` | `Type` | `type` |
| `permission_policy` | `PermissionPolicy` | `permissionPolicy` |

The C# team capitalizes all four fields, as a Go team would. The PHP team, like a Java team, changes the policy field to `permissionPolicy`. The meanings carry over: the array holds per-tool overrides for `agent_toolset_20260401`, the name picks a built-in tool, the optional type repeats it, and the policy controls confirmation of calls.